On Monday mornings, Priya, who leads support at a language school, needs to learn what happened over the weekend. An automated assistant has been answering students, and she wants to read what it said, see how satisfied the students were, and find the cases that a staff member has to pick up. She already works in Claude and would prefer to stay there.

If the school's assistant is a customer support AI Agent built with Quickchat AI, the Quickchat AI plugin in the Claude marketplace handles this review. According to its listing, a user can review the AI Agent's conversations, its CSAT (customer satisfaction) and its handoffs, and can triage what needs a human, all without leaving Claude. Priya can read the weekend's conversations, check CSAT, look through the handoffs, and sort out which students need a person on her team.